Someone who has decided to use Anthropic's Claude models by way of Amazon Bedrock needs to know where to go first. Getting started means opening Amazon Bedrock's own console. For a new user asking how to begin with Claude on this platform, the answer is a visit to the Amazon Bedrock console.